Checking a market-size slide in a pitch deck comes down to four questions. Do the figures attributed to each source agree with the original documents? Was the consensus figure calculated correctly? Are the projection years consistent across every figure? And do projections derived from a compound annual growth rate (CAGR) hold up when verified by hand with the CAGR formula? Anthropic's Pitch Agent plugin, in anthropics/financial-services, lists these checks for market sizing/TAM (total addressable market) slides in its pitch-deck skill's Content Mapping Reference.